# How to dispatch your first session in Claude Code agent view

Agent view is one screen for dispatching and watching background Claude Code sessions. It is in research preview, so its interface and shortcuts may change.

**1. Open it.** From your shell, run:

```bash
claude agents
```

**2. Confirm that the screen opened.** If the command prints a count followed by your configured subagents and then exits, agent view is unavailable in your environment. Install the latest version and try again:

```bash
claude update
```

Should agent view still fail to open after the update, check whether it has been turned off. Two switches disable background agents and agent view entirely: the `disableAgentView` setting with the value `true`, and the `CLAUDE_CODE_DISABLE_AGENT_VIEW` environment variable. An administrator can also enforce the shutoff through managed settings.

**3. Expect an empty list.** Until you have dispatched a session, there is no session list. In its place you see the section headers with nothing in them, a description under each header, and one line of explanation above the input.

**4. Describe a task.** Type into the input at the bottom and press `Enter`. The input wants a description of work rather than a conversational opener:

```text
investigate the flaky checkout test
```

A prompt shorter than four characters is rejected with a `Too short` hint, which prevents a stray keystroke from starting a session. Typing `hi` gets that hint.